**Enterprise Frontier Safeguards: how access is granted on each platform**

Enterprise Frontier Safeguards (EFS) is an Anthropic program that a company can turn on only after Anthropic approves it. EFS is in beta. It is offered under the company's agreement with Anthropic, which includes documents such as the Internal use only terms, the Commercial Terms of Service and the Service Specific Terms.

The route to access depends on where the company runs Claude. Three platforms share one route: Claude Platform, Claude Platform on AWS and Claude Models on Google Cloud (Anthropic managed). On these, the company submits an application in the Verification Portal, the site that Anthropic provides for applying to its programs. The program is meant for established organizations whose details Anthropic can verify from public records. A review can last several weeks, so a rollout plan should allow for that time.

Two other platforms have their own routes. Amazon Bedrock customers get EFS access through AWS. Customers of Claude Models on Google Cloud (Google managed) get it through their Anthropic account team, and those without an account team contact the Anthropic sales team. The two Google Cloud offerings therefore differ: the Anthropic managed one uses the Verification Portal, while the Google managed one goes through the account team.

One more case overrides the standard application. When a software vendor has asked a company to apply, that company follows the separate process for applying from a vendor's link.